**Q: Nobody's around to approve tool calls when a scheduled job runs. How does the cookbook's repository reviewer handle that, and what caps the bill?**

The "Build a Scheduled Repository Reviewer" recipe, a standalone Claude Agent SDK recipe in anthropics/claude-cookbooks, runs unattended by combining pre-approved tools with this permission mode:

```python
permission_mode="dontAsk"
```

Pre-approval is the role of `allowed_tools`, which decides which tools run without prompting, and this read-only reviewer restricts it to `Read`, `Glob` and `Grep`. Two further settings bound each run: `max_turns` caps the number of turns a run can consume, and `max_budget_usd` caps its spend.